**Day one builds the scaffolding**

A property manager's maintenance-request tracker is too large for Claude to finish in one context window. The developer plans a loop that sends the same instructions each round, and expects each round to spend time working out again how to launch the server and run the checks.

Anthropic's guidance for current Claude models, including Claude 4.6 and later models and Claude Haiku 4.5, uses a different prompt for the very first window. That window sets up a framework by writing tests and creating setup scripts. Later windows iterate on a todo-list. A script such as `init.sh`, which gracefully starts servers and runs test suites and linters, prevents repeated work in every fresh window.

```text
First window: Write the tests. Create init.sh to start the server and run
the test suite and linter. Write a todo-list.

Later windows: Run init.sh, then work on the next item in the todo-list.
```